# How to stop using an Amazon S3 bucket with Enterprise Frontier Safeguards through the Admin API

Enterprise Frontier Safeguards (EFS), in beta on Claude Platform, can send a workspace's Sealed Safety Data to a customer-owned Amazon S3 bucket. Retiring that bucket through the Admin API takes four steps, and the order is fixed.

**1. Detach the bucket from every workspace.** A workspace can name the bucket in two fields: `inference_data_privacy.safeguards_storage` and `inference_data_privacy.transcripts_storage`. Set each one that names your bucket to type `internal`. A single request can carry both. Because Anthropic might refuse a detach that leaves Anthropic Human Review off, this Python SDK request also turns review back on through `human_review`:

```python
client = anthropic.Anthropic()

workspace = client.beta.organization.workspaces.update(
    "wrkspc_01JwQvzr7rXLA5AGx3HKfFUJ",
    inference_data_privacy={
        "safeguards_storage": {"type": "internal"},
        "human_review": {"type": "enabled"},
    },
    betas=["efs-2026-10-01"],
)
```

**2. Keep the bucket while it drains.** When the last workspace has been detached, the bucket's status changes to `draining`. Waiting does not end that status. Only two actions do: attaching the bucket again, or deleting its External Storage.

**3. Delete the External Storage.** This object is Anthropic's record of your bucket. It is not the bucket. The Python call returns an object that holds the deleted `id`:

```python
deleted = client.beta.organization.external_storage.delete(
    "estrg_01SDCCSbTxrXDpWc1phhtcfK"
)

print(f"id: {deleted.id}")
```

On Claude Platform on AWS, this delete isn't possible once a workspace has used the bucket. On Claude Platform, it is possible for an S3 bucket only if Anthropic's records show that your organization uses Claude for internal tools alone.

**4. Remove Anthropic's access.** This comes last, after the delete finishes, and it means removing the bucket's IAM roles.